The judgment layer is the fourth step of `ai-tool-handoff`, a skill in the corporate-legal plugin of Anthropic's `claude-for-legal` repository. After Luminance or Kira has found the clauses, this step asks whether each flagged change-of-control provision is actually triggered by the deal. It considers that stock sales, asset sales and mergers have different triggers, how the contract defines "change of control" (majority ownership, board control or something else), and whether there is a carve-out for this type of transaction. The skill calls this "the part the tool can't do." Output goes to diligence findings in house format.